Incoming messages at a pet-sitting marketplace are sorted into categories by Claude Haiku 4.5 through the Claude API. The prompt carries sample messages, yet all of them are polite, two-sentence notes about dogs that the developer made up in an afternoon. Real traffic includes rambling complaints, one-word pings and questions about parrots.

Examples in a prompt for current Claude models, Claude Haiku 4.5 among them, should have two qualities. They should be relevant, mirroring the actual use case closely. They should also be diverse, covering edge cases and varying enough that Claude doesn't pick up unintended patterns, such as a shared length or topic that was never meant as a rule.

The developer rebuilds the set to resemble real traffic: a long angry message, a fragment, a note about an exotic pet, and one that touches two categories.